A maintainer reading her repository's Actions history sees an extra workflow fire twice around every automated review, and she wants to understand what it verifies before she trusts it.

That is `gate.yml`, the hard gate in Anthropic's pr-review-crew quickstart, which sets the approval check `review-crew / people` through the repository owner's own GitHub App. It runs from the default branch at two moments: when each review run starts, while the check waits, and again after the run ends. The gate checks that review run's file, pull request, branch and head. It works out the critical areas again, using the default branch and GitHub's own list of changed files. A changed base is treated as doubt. It also never lowers a count of required approvals that the App set earlier.